**Telling the Claude API which external key to return**

To pick out one CMEK external key config among those in an organization, a caller writes the key's ID into the last segment of the request URL. That segment accepts a string no longer than 2048. In the beta Get External Key endpoint of the Claude API, this value is the path parameter named `external_key_id`, and no other path parameter exists on the route.

```bash
curl https://api.anthropic.com/v1/organizations/external_keys/$EXTERNAL_KEY_ID \
    -H 'anthropic-version: 2026-10-21' \
    -H "Authorization: Bearer $ANTHROPIC_API_KEY"
```